An escape-room company generates puzzle stories, and its backend has a hand-written loop that resends declined prompts to a second model. The team plans to move part of its traffic to Google Cloud and asks whether a built-in option exists in both places.

Server-side fallback does this handover inside the platform. It is in beta on the Claude API and in beta on Claude Models on Google Cloud (Anthropic managed). The beta header is `server-side-fallback-2026-07-01`.

These models are supported:

- `claude-fable-5`, `claude-fable-5-1`, `claude-fable-5-2`
- `claude-mythos-5-1`, `claude-mythos-5-2`
- `claude-opus-5`, `claude-opus-5-5`, `claude-opus-5-6`
- `claude-sonnet-5-5`, `claude-sonnet-5-6`

The team should confirm that its story model is on the list before replacing the loop. It still needs handling for `stop_reason` `refusal`, which is returned when every model declines.